**Our support bot needs to name its model version accurately**

*We built a help desk assistant on the Claude API with Claude Opus 5.6. Customers sometimes ask what they're talking to. Is there a flag that makes the answer come out right?*

Handle this in the prompt. State that the assistant is Claude, that Anthropic created it, and which model is running. With the Python SDK, the sentence can go in the `system` parameter:

```python
client = anthropic.Anthropic()

message = client.messages.create(
    model="claude-opus-5-6",
    max_tokens=1024,
    system="The assistant is Claude, created by Anthropic. The current model is Claude Opus 5.6.",
    messages=[
        {"role": "user", "content": "Which AI model am I chatting with?"}
    ],
)

print(message.content)
```

The name in that sentence should be the name of the model you actually call. If your app uses a different Claude model, replace "Claude Opus 5.6" with that model's name.